Which should a team pick when installing Claude Platform MCP tunnels (research preview) on Kubernetes: letting the chart authenticate to the Tunnels API, or supplying credentials themselves? Anthropic recommends the first, where the Helm chart authenticates with Workload Identity Federation. Its prerequisite is a federation rule carrying the scope `workspace:manage_tunnels`, and the option is called programmatic access. The alternative, in which the chart has no such access and the operator provides everything, is known as manual provisioning.